**Pre-launch checklist for fallback credit retries**

Fallback credit lets a retry on a fallback model redeem a token from a Claude refusal for a cache credit. Confirm each item before shipping.

- [ ] **The model is supported.** The list is claude-opus-5, claude-opus-5-5, claude-opus-5-6, claude-sonnet-5-5, claude-sonnet-5-6, claude-fable-5, claude-fable-5-1, claude-fable-5-2, claude-mythos-5-1 and claude-mythos-5-2.
- [ ] **The beta is on.** The feature is in beta and uses this header:

```text
anthropic-beta: fallback-credit-2026-07-01
```

- [ ] **The platform offers it.** The beta covers the Claude API, Microsoft Foundry, Claude Platform on AWS, Amazon Bedrock (with bedrock-runtime), and Claude Models on Google Cloud, whether Anthropic managed or Google managed.
- [ ] **Identity is understood.** Amazon Bedrock and Claude Models on Google Cloud (Google managed) have no workspaces. On those platforms the token is tied to the caller identity.
- [ ] **Both requests carry the same betas.** A beta sent on only one of them can fail the match, and the message is identical to the one for a body difference.
- [ ] **Thinking blocks survive.** Code that removes them is the other thing to check when two bodies look equal and the API says that they differ.
- [ ] **The retry doesn't set `fallbacks`.** A token alongside that parameter returns ``fallback_credit_token: cannot be combined with `fallbacks` ``. Remove `fallbacks`.
- [ ] **Structured or forced requests resend the original body.** Appending the refusal's partial response as an assistant message isn't available when the request set `output_config.format` or a `tool_choice` of `any` or `tool`. The error begins `fallback_credit_token: the appended-assistant retry form is not available`, and the fix is to resend the original body without that assistant message.